Every quarter, someone at a bike-share operator spends an afternoon swapping out the secret that their AWS servers use to ask Claude for summaries of repair tickets. The team would like that chore to disappear.

Workload Identity Federation (WIF) on Claude Platform fits this setup. It lets code in CI, on a server, or in a cluster call the Claude API with short-lived tokens, so no key has to be created, copied, or rotated. The code acts as a service account, a named identity in the organization that isn't a person, scoped to one workspace.

WIF depends on an identity provider: a service that hands the workload a signed token stating what it is. Many platforms call these OIDC tokens. AWS issues them, as do GitHub Actions, Google Cloud, and Kubernetes. An organization admin sets up WIF in the Claude Console.